**Writing the first words of Claude's reply myself**

*A tutorial showed me how to put the opening words of the answer in an assistant message so the model continues from them. I tried it with `claude-fable-5-2` and got an error. Did I format it wrong?*

Formatting isn't the problem. That technique is called prefill, and Claude Fable 5.2 doesn't accept it: prefilling the assistant message returns a 400 error. Claude Mythos 5.2 does the same, and Claude Fable 5.1 already rejected it. Remove the partial assistant message and state what you want in the system prompt. If your prefill was meant to make the answer open with a one-line summary, write a system prompt instruction asking for that.